Before someone can take a Linked billing app on Claude Platform (beta) through testing and publication, two conditions have to hold. First, the app needs its Linked billing setup finished beforehand. Second, the person doing the work needs a particular role in the organization, and that role is Admin.